The 2026 State of AI Agents Report, published by Anthropic, argues that moving from task automation to process orchestration is "a fundamentally different use case—and a different value proposition." Process orchestration here refers to agents handling multi-stage and cross-functional work rather than single steps. In the report's view, organizations that master such deployments can gain advantages in speed, consistency and scale that simple automation can't deliver.